**`normalize_subtasks` fallbacks for string input**

`normalize_subtasks` converts the Workflow tool's `subtasks` input into a list of prompts in Anthropic's Python orchestration mode example for the Claude API (`claude-opus-5-6`), without assuming a clean array.

```python
if isinstance(raw, str):
    try:
        raw = json.loads(raw)
    except json.JSONDecodeError:
        raw = raw.splitlines() if "\n" in raw else [raw]
if not isinstance(raw, list):
    return []
return [task.strip() for task in raw if isinstance(task, str) and task.strip()]
```

A string is first tried as JSON. If parsing fails, it is split on lines, or kept as one subtask when it has no newline. Non-list values give `[]`, and non-string or blank items are dropped.